**Q: Give me the short checklist for the Azure container that Claude in Microsoft Foundry lives in. What should I write down afterward?**

That container is called a Foundry resource, and you set it up from the Foundry portal.

1. **Region:** it must be an Azure region where your chosen Claude model is available.
2. **Creation:** select a resource that already exists, create a new one, or create a Foundry project, which creates a resource for you.
3. **Name:** record the resource name. It replaces `{resource}` in endpoints such as `https://{resource}.services.ai.azure.com/anthropic/v1/*`.
4. **Network (optional):** add the resource to a private network (Azure Virtual Network) if you want to restrict network access.

A resource named `example-resource` therefore serves requests at the host `example-resource.services.ai.azure.com`. After the resource exists, you still need to deploy a Claude model inside it.